**`attachment` fields in an Inference hooks request body**

Blocks with `type` set to `attachment` give an Inference hooks AI security server (Claude Enterprise only) four facts about a file: `file_name` is the original name or path, `media_type` is its media type, `size_bytes` is the original file's size, and `text` is its text content when available. That text may be extracted document text, an audio transcript, or link metadata. Raw attachment bytes are never part of a prompt frame.

```json
{
  "type": "attachment",
  "file_name": "q2-report.txt",
  "media_type": "text/plain",
  "size_bytes": null,
  "text": "Q2 revenue grew 14% quarter over quarter..."
}
```